A clinical project manager is writing the part of a drug trial protocol that says who must be told if the study is halted before its planned end.

The clinical-trial-protocol skill in Anthropic's anthropics/life-sciences repository sets out these notifications in Section 10.2, Study Discontinuation and Closure. FDA is notified for IND/IDE studies, within the timeframe that regulations require. The IRB, the study's review board, is told immediately and given the reason for termination. All enrolled participants receive a letter explaining the termination, and investigators at all sites are notified.

There is also a registry step: the study's status on ClinicalTrials.gov is updated to "Terminated", with the reason. His text should keep the timing distinctions, since the IRB notice is immediate while the FDA notice follows the regulatory timeframe.